Chaining Prompts, Tool Use, and Search & Retrieval are the three topics that Anthropic's Prompt Engineering Interactive Tutorial places outside its numbered chapters. The course, hosted on GitHub in anthropics/courses, treats them as even more advanced methods and lists them after Chapter 9 in its table of contents. They make up the tutorial's appendix, which is named "Beyond Standard Prompting".